A paralegal has just connected a new tool to his team's setup. The jurisdictions and severance answers are still right, and he only wants the record of connected tools brought up to date. The `cold-start-interview` skill in the `employment-legal` plugin of the claude-for-legal repository has a flag for this case:

```
/employment-legal:cold-start-interview --check-integrations
```

With `--check-integrations`, the skill skips the interview. It re-runs only the Part 0 check called "What's connected?" and then rewrites the `## Available integrations` table in the plugin's configuration file, `~/.claude/plugins/config/claude-for-legal/employment-legal/CLAUDE.md`. He is spared the footprint questions, the handbook and the termination memos. During the check, Claude is told to report ✓ for a connector only if an MCP tool call to it actually succeeded.